**I put `isReadOnly: false` in my `tool.check` matcher to catch calls that modify things, and my Claude Code mod's hook never fires. Bug?**

That is the expected behavior: with `isReadOnly: false` in a matcher, the hook never runs. For a call that isn't read-only, the field is absent, not `false`. The matcher, which filters the events a hook handles, is for selecting read-only calls:

```javascript
on('tool.check', { tool: 'Bash', isReadOnly: true }, hook)
```

For calls that aren't read-only, leave the field out of the matcher and test it in the hook body:

```javascript
on('tool.check', { tool: 'Bash' }, async ($, e, next) => {
  const decided = await next(e)
  if (e.isReadOnly || decided.decision === 'deny') return decided
  return { decision: 'ask', reason: 'This command is not read-only' }
})
```

`e.isReadOnly` requires Claude Code v2.1.304 or later.